The trade-study-report skill in Claude for Manufacturing does not allow the Residual risks section of its decision memo to be skipped. Residual risks are those the recommended option still carries after winning. The skill's reasoning is that "Every design has open risk, including the winner." A memo that recommends an option and lists no risks gives the impression that the analysis found none, and the skill regards that as a stronger claim than any real trade study supports.